A sports-league scheduler uses Claude to write fixture announcements. After a prompt tweak the average nudged upward, but its cell in the eval report has no colour, and the developer suspects a rendering bug.

The hillclimb report leaves a cell neutral when the change against the baseline is within noise. In `state.json` (schema `hillclimb/v2`), each variant (a version under test) may carry:

```ts
paired?: { [split]: { [metric_id]: PairedDelta } }
```

A `PairedDelta` summarises per-case differences from the baseline over cases present in both variants, with `mean`, `ci_lo`, `ci_hi`, `n` and `significant`. The `significant` flag is true when the confidence interval excludes zero, and the renderer heat-tints a cell only on that flag. The numbers remain in `paired` for audit, so the developer can look up the split and metric and check the interval.